**What is the Airwallex AgentOS plugin I keep seeing in the Claude marketplace?**

Airwallex AgentOS is a plugin listed in the Claude plugin marketplace. Its listing says that it brings "Airwallex's global financial infrastructure to Claude." In practice, the listing's pitch is that you orchestrate actions across your Airwallex account by describing them in plain language. The examples it offers include setting up invoices from a purchase order and checking your current cash position across currencies. That description of what AgentOS can do is the listing's own claim about the plugin.